A designer at a concert venue notices that the ticket picker shown in Claude looks like a white slab pasted onto the conversation when dark mode is on. She wants it to look as if it belongs there.

The picker is an MCP-app widget, and the host renders its iframe inside the host's own card chrome. For that reason the `build-mcp-app` skill in Anthropic's `mcp-server-dev` plugin has widgets paint a transparent background, declare both color schemes, and adopt the host's CSS tokens, so that they blend in across light and dark themes and across hosts.

```html
<meta name="color-scheme" content="light dark" />
```

```css
:root {
  --ink:  var(--color-text-primary,   #0f1111);
  --sub:  var(--color-text-secondary, #5a6270);
  --line: var(--color-border-default, #e3e6ea);
}
html, body { background: transparent; color: var(--ink); }
```

The tokens `--color-text-primary`, `--color-text-secondary` and `--color-border-default` come from the host, and the widget maps them to short local names.